During a negotiation, the other side sends back a supply agreement with one definition reworded, and a procurement contracts manager needs to know what else that small change touches. Definely, a contract review plugin in the Claude marketplace, describes capabilities for this problem. Its listing says that Definely's MCP server, which provides the plugin's tools to AI assistants, can do four things: resolve definitions, validate cross-references, map dependencies and run structural diffs. A structural diff is a comparison made at the level of the contract's structure, and the listing gives the purpose as being able "to see how edits propagate across an agreement." For the manager, the reworded definition is the edit, and its spread through the agreement is what Definely says the server can show. The plugin is added to Claude from its listing.